An analytics manager at a publisher skims the answers his Slack assistant gave last week and cannot say which were good. One may have come from a table that had stopped updating.

Anthropic's data team holds that answer quality cannot be eyeballed, so it logs a structured event for every question handled by Claude Tag, its data analytics agent in Slack. As listed in the team's August 13, 2026 article, the event includes:

- which skill files (markdown instructions Claude references) were loaded, and at what version;
- whether the user reacted with 👍/👎 or replied with a correction;
- any open data quality warnings on the tables touched.

The warnings also go to the reader. Anthropic surfaces them in the answer's footer, so a stale-data alert sits next to the number it affects and does not stay invisible.